Freezing the encryption key registrations of an organization on Claude Platform on AWS means blocking every write route under `/v1/organizations/external_keys`. Verb wildcards fall short of that goal. A denial of `Create*`, `Update*`, and `Delete*` does not stop a principal from registering a key or removing a registration, since those wildcards fail to match the two actions involved, `RegisterKey` and `DisableKey`. The complete set of IAM actions to deny is:

```text
aws-external-anthropic:RegisterKey
aws-external-anthropic:UpdateKey
aws-external-anthropic:DisableKey
```